**Can I prompt a status update from Claude Fable 5.2 only when it's been quiet, instead of asking for constant narration?**

You can, provided your platform supports mid-conversation system messages (system messages added partway through a conversation). Have your harness count consecutive tool-calling steps that give the user nothing to read. Once several pass in a row, append this after the latest tool results:

```text
The user hasn't heard from you in a while: say in a few words what you're doing, then continue.
```

Send it as a turn-scoped system message (`clear_at: "next_user_message"`, beta, `mid-conversation-system-clear-at-2026-08-21` header), and leave it in `messages` afterward. On Anthropic's multi-turn coding tasks, this reminder roughly halved the longest silent stretch, and tokens and time didn't noticeably increase.